The author of a report-formatting skill at a consulting company asks the IT administrator how often colleagues save its files to their own computers. She has been tallying this by asking around in chat.

The administrator can look it up in the Compliance API activity feed, filtering on `claude_skill_downloaded`:

```
GET /v1/compliance/activities?activity_types[]=claude_skill_downloaded
```

This activity appears only when a member explicitly downloads a skill's files to their device. Three actions count: using the Download action in Claude, saving a single file from the skill viewer, and asking one of their Claude apps to install the skill. It is not a measure of how many people use the skill, because background syncs to the Claude apps, viewing the skill in the app, and services that read the skill on the member's behalf leave no such record.